The agent's `tools` list is where a custom tool, one that your own code runs, gets declared in Claude Managed Agents (beta). Each entry has `"type": "custom"`, a `name`, a `description` and an `input_schema`, which is an object schema with `properties` and `required`. The `name` must match the tool that your self-hosted worker registers.

```json
{
  "type": "custom",
  "name": "get_order_status",
  "description": "Look up an order in the internal fulfillment system by order ID.",
  "input_schema": {
    "type": "object",
    "properties": {
      "order_id": { "type": "string", "description": "The order ID" }
    },
    "required": ["order_id"]
  }
}
```